With three unsolved questions on his whiteboard, a probabilist wonders whether to feed them all in at once from his usual project folder. Anthropic's math-proof plugin for Claude Code expects something stricter: an empty working directory, one directory per problem, and one run at a time. From the first empty directory he starts Claude Code and calls a skill:

```
claude --model claude-opus-5-5 --effort high
> /math-proof:solo <the complete problem statement, or the path of a file holding it>
```

The multi-agent `/math-proof:siege` is entered the same way. The two skills write to different places: `solo` under `./math-proof-solo/` and `siege` under `./math-proof-run/`. When the run finishes, the session tells him where the resulting `proof.md` is. His second and third questions each get their own fresh directory and their own run.